A `/search` call that real Glean rejects with `403` (the credential is not configured or lacks access) or `422` (the query is invalid) comes back with a structured JSON body in this form:

```json
{"errorMessages": [{"source": "...", "errorMessage": "..."}]}
```

Each item in the list pairs `source` with `errorMessage`. Anthropic's enterprise-search skill, from the claude-tag-plugins repository, identifies this shape in its Glean API reference as the `ErrorInfo` object.